To list a private GitLab project as a plugin source in a marketplace synced to claude.ai on a Team or Enterprise plan, keep it on the GitLab host that also holds the marketplace repository. Sharing the host isn't enough on gitlab.com, where the two must also share a top-level group or user namespace. Organization sync reads GitLab through a GitLab configuration (public beta) and allows this kind of private source for the types `url` and `git-subdir`.